`./data/train.tsv` and `./data/test.tsv` are the two datasets of the Claude Cookbook guide "Classification with Claude" (May 19, 2024). The training file holds 68 labeled examples that serve as the pool for retrieval-augmented generation (RAG), in which relevant examples are retrieved for each query. The test file also holds 68 examples, used to evaluate the classification approaches. Claude 3 Opus synthetically generated the problem definition, data and labels. The guide reads both tab-separated files in Python with pandas:

```python
import pandas as pd

test_df = pd.read_csv("./data/test.tsv", sep="\t")
train_df = pd.read_csv("./data/train.tsv", sep="\t")
```